**Models that need no 1M settings in Claude Desktop on 3P**

Some model IDs, such as `us.anthropic.claude-opus-5` on Amazon Bedrock, are recognized by Claude Desktop on third-party (3P) as having a native 1M context window. The window that chats, tasks, and Code sessions assume for such an ID stays the same whether or not its `inferenceModels` entry includes `supports1m` or `prefer1m`, so administrators can omit both fields. Anyone running a version older than 2.19675.0 with an LLM gateway should check the separate guidance on assumed context windows for gateway sessions.